# How to turn on the Mantle endpoint in Claude Code (Bash or Zsh)

These steps point Claude Code at Mantle, the Amazon Bedrock endpoint that uses the native Anthropic API shape. They assume that your AWS credentials are already configured.

**1. Set the switch and the region.** Export `CLAUDE_CODE_USE_MANTLE` together with your AWS region:

```bash
export CLAUDE_CODE_USE_MANTLE=1
export AWS_REGION=us-east-1
```

You do not have to supply an endpoint address. Claude Code builds the Mantle URL from the AWS region, and it resolves that region with the same precedence that it applies for Amazon Bedrock generally.

**2. Override the URL only if you need to.** When your requests must go to a custom endpoint or a gateway, set `ANTHROPIC_BEDROCK_MANTLE_BASE_URL` to its address. Claude Code then uses that value in place of the URL that it would have constructed from the region.

**3. Choose a model.** Pass a Mantle model ID to the `--model` flag at startup:

```bash
claude --model anthropic.claude-haiku-4-5
```

If Claude Code is already open, the `/model` command sets the model from inside the session. Use an ID that your organization has been granted.

**4. Check the result.** Type `/status` inside Claude Code and read the provider line. With Mantle active, it says `Amazon Bedrock (Mantle)`. A session that has both the Invoke API and Mantle enabled reports `Amazon Bedrock + Amazon Bedrock (Mantle)` instead, so that text tells you both providers are in use.